**OK, I had Claude generate my test inputs and saved them. What have I gained, and what's left to do?**

You now have a repeatable process for creating evaluation datasets that match your specific use case. An evaluation dataset is the set of input examples that get combined with your prompt and sent to Claude. In the Claude Academy course "Claude with Amazon Bedrock", the use case is a prompt that returns AWS-specific Python, JSON, or regular expressions, so the generation prompt asks Claude for AWS tasks of those kinds. Generating the dataset is the foundation, and two steps follow it: running evaluations, and measuring prompt performance. A three-case dataset like the course's suits initial development, but production evaluation needs significantly more examples with greater variety.